**Q: I'm new to MCP and keep seeing "task ID". What did the tasks proposal add, and can I come back for a result whenever I like?**

SEP-1686, a Model Context Protocol (MCP) proposal created on 2025-10-20, introduced two linked things: the task primitive and an associated task ID. The task ID is what you use to query a task's state and its results.

You cannot come back indefinitely. Under that design, querying works only up to a certain duration after the task has completed, and the server defines that duration, so a client has to collect the result within that window. SEP-1686 records the experimental feature shipped in the `2025-11-25` specification; check the current MCP specification for authoritative requirements.